Re-explaining a research program to Claude, keeping up with the literature, and judging a newly released model are each addressed by something a scientist can build. A workspace holding the research context removes the repeated explanation, a weekly agent reports new papers in the field, and a benchmark of five tasks reveals whether the new model does the scientist's work better. All three come out of Claude Academy's beta course AI Fluency for Scientists.